A snapshot of an organization's security controls and their results, taken at one moment, is what the Claude Compliance API hands back when a client calls `GET /v1/compliance/organizations/{organization_id}/security_posture`. Five fields make up that snapshot: `organization_id`, `evaluated_at`, `controls`, `comments_status` and `type`, the last of which always holds `"security_posture"`. The name of this response object is `SecurityPostureRetrieveResponse`.